**Q: E2E tests for Canopy come in the last phase, along with the polish work?**

That's right. The Canopy build plan, a spec for a JIRA-like project management app in Anthropic's archived anthropics/riv2025-long-horizon-coding-agent-demo repository, places end-to-end (E2E) tests in Phase 4, titled Integration + Polish. They run against the running frontend and API and are step 48 of 49.

Phase 4 spans steps 42 through 49. It opens with user preferences and theme switching, then export/import functionality, then keyboard shortcuts throughout the app. Animations and polish come after that, followed by dark theme completion and performance optimization. Once the E2E tests are in place, the last step is final testing and bug fixes.